An administrator named Olu wants to pause the use of his organization's own encryption keys on a test user profile for Claude on Google Cloud's Agent Platform. He assumes that he can flip the setting back later and find the keys still assigned.

He should know what the off switch does first. In the Claude API's beta endpoint Update Google-Managed Data Controls (`POST /v1/user_profiles/{user_profile_id}/providers/google/data_controls`), `cmek` is the customer-managed encryption key control, and this body disables it:

```json
{"cmek": {"type": "disabled"}}
```

Besides turning the control off, that request removes the key from every region. To resume, Olu sends `cmek` with `"type": "enabled"`, the form that turns the control on and that also changes keys while the control is already on. An enabled control needs a key in at least one region, so he should note his External Key IDs (`ekey_...`) before disabling.